bioRxiv and medRxiv are preprint servers. They host research papers in the biological and medical sciences that have been posted before peer review. These two servers are what the bioRxiv Connector, a listing in the Claude marketplace on claude.com, opens up to Claude, so the preprints that Claude reaches through it come from biology and medicine.